**Troubleshooting: a Claude Messages API stream handler mishandles events or tool inputs**

The event descriptions below come from reference answers in the evaluation set of the Claude Cookbook's Retrieval Augmented Generation guide, published July 2, 2024, and reflect the Claude API as described at that date for older models.

*Symptom: the handler fails on an event that arrives between two expected ones.*
A Messages API stream follows this order:

1. One `message_start` event.
2. Content blocks, each with its own start, delta and stop events.
3. `message_delta` events.
4. A final `message_stop` event.

`ping` events may be dispersed anywhere in that sequence. A handler that assumes each event leads directly to the next listed one needs to tolerate them.

*Symptom: the handler quits before the response is finished.*
Check whether it treats a block's stop event as the end of the stream. That event closes a single content block. The stream itself ends at `message_stop`, after the `message_delta` events.

*Symptom: JSON parsing fails during tool use.*
Tool use, the capability for integrating Claude with specialized applications, was listed among Claude's enterprise capabilities together with a 200K token context window, multimodal input, and enterprise-grade security and data handling for sensitive information. Streaming it requires telling two delta types apart. A text delta carries an update to text content. An input JSON delta carries a partial JSON string belonging to a tool's input, so a single fragment is not the full input. Accumulate the partial strings from the `content_block_delta` events and parse the complete JSON after `content_block_stop` arrives.